Employees ask an HR bot about leave policy, and every answer points to the passage in the handbook that supports it. To cut costs, the developer planned to store the individual quoted references so that repeat questions could reuse them.

Those references are citations, and in a Claude Messages API request they are sub-content blocks, meaning pieces nested inside another block. Prompt caching cannot cache sub-content blocks directly; it caches the top-level block instead. For citations, that means the top-level document content blocks that serve as the material being cited.

The developer should send the handbook as a document block in a user turn and put `cache_control` on that block. Later questions then read the handbook from the cache while answers keep their citations. Citations should stay enabled throughout, because toggling them modifies the system prompt and invalidates the system and messages caches.